# Lookup table: what your setup triggers in a move to Claude Opus 5.6

Many migration steps for Messages API code depend on two things at once: what your application uses and which model it runs today. Find your feature in the left column, then confirm that your current model appears on the right. "Group A" means Claude Opus 5.5, 5, 4.8, 4.7, 4.6, 4.5, 4.1, Claude Sonnet 5.5, and Claude Sonnet 5.

| Your setup | What to do for Claude Opus 5.6 | Starting models |
|---|---|---|
| Zero data retention (ZDR) or a cloud platform | Meet the data retention requirement | Any |
| Claude Models on Google Cloud (Google managed) | Use a global or multi-region endpoint | Claude Opus 4.6, 4.5, 4.1 |
| Thinking budgets | Switch to an effort level | Claude Opus 4.6, 4.5, 4.1 |
| Sampling parameters | Remove them | Claude Opus 4.6, 4.5, 4.1 |
| Structured outputs or strict tools | Handle output that fails your schema, and remove nonstandard keywords such as `nullable` | Group A |
| MCP (Model Context Protocol) connector | Pin MCP tool lists (beta) | Group A |
| An MCP server that the API rejects | Rename it | Group A |
| Streamed summaries, LiteLLM, or a client that waits for text | Show progress and avoid timeouts | Group A |

One related step depends on the model alone. Set the effort level explicitly when coming from Claude Opus 5, 4.8, 4.7, 4.6, 4.5, Claude Sonnet 5.5, or Claude Sonnet 5. A given level does not mean the same amount of thinking on every model, so start at `medium` and compare quality, cost, and latency on your own tasks.

As an example, a Claude Opus 4.6 app on Google Cloud (Google managed) matches both the retention row and the endpoint row.